**Q: Am I right that Zoom's two classic Contacts scopes point at the same API and only differ in whose contacts they cover?**

That's correct. The Zoom plugin for Claude, in the anthropics/knowledge-work-plugins repository, lists two classic OAuth scopes (named permissions a Zoom app requests) under Contacts. The first, `contact:read`, is described as "View current user's contacts". The second, `contact:read:admin`, is described as "View all users' contacts". Both have a single associated API, Search company contacts. The distinction therefore lies in reach: the plain scope covers the current user, while the `:admin` variant covers all users.